After an admin at a media company changed a marketplace's default access, every plugin followed except one. A provisioning script had earlier written that plugin's company-wide value, identical to the default at the time, and the developer had thought the write harmless. In the Plugins API for Claude Enterprise organizations, setting the `organization` target of an organization-owned plugin stops it inheriting its marketplace's default, even when the values match. The field `organization_installation_preference_inherited` becomes `false`, and later default changes are not followed.

Removing the organization-wide setting restores inheritance, and group settings are unaffected. In Python, with the `write:plugins` scope:

```python
client = anthropic.Anthropic()

removed_setting = client.organization.plugins.installation_settings.remove(
    "organization",
    plugin_id="plugin_01Hq3vX8kZcN2mB7pR4tY9wL",
)
```

The underlying request is `DELETE /v1/organizations/plugins/{plugin_id}/installation_settings/organization`.